**Q: We sell shirts in several sizes and colors. How should that look in an anthropics/commerce-agents backend, and which id goes in the cart?**

A product or listing sold by size, color or tier is modeled as a family record that carries `options`. Each variant, such as one size in one color, is its own record with `option_values` and `variant_of`. The cart takes a variant's id, and so do price or restock writes. The gates, the checks on provenance and caps, hold a family's id. If your platform organizes its catalog differently, `docs/backends.md` in the repository has the mapping from common catalog models. That file also says what to return for a figure the platform cannot supply.